Every valid agent token fails at a sheet-music catalog's token endpoint. The cause turns out to be a single variable named `issuer`, which the code compares against both the sender and the recipient fields.

Workload authorization grants, the JWTs that Anthropic signs for agents in Claude Managed Agents (beta, by request), involve two separate issuer URLs. The customer issuer is an Anthropic URL identifying the organization that runs the agents, and `iss` must exactly match one that the catalog has stored. The second URL identifies the catalog's own authorization server, and `aud` must be exactly that value.

```json
{
  "iss": "https://identity.anthropic.com/issuers/iss_abcdefghijklmnopqrstuv",
  "aud": ["https://auth.example.com"]
}
```

`aud` may arrive as a string or as an array. An array passes only when the server's issuer is its sole item.